To keep recall high, meaning few real vulnerabilities are missed, a discovery agent may still report findings it failed to reproduce, provided they are flagged as unproven. Where a sandbox can run the target, though, the agent should attempt a failing test, a crashing input or a script that demonstrates the bug. Such a proof of concept sharpens the finding through iteration and hands the separate verification agent something concrete to assess. This guidance is part of the discovery step in Anthropic's May 2026 guide "Using LLMs to secure source code."